**Q: I just found Anthropic's finance plugin on GitHub. What is the journal-entry skill in it for?**

The journal-entry skill is part of the finance plugin in the repository anthropics/knowledge-work-plugins. It prepares journal entries with proper debits and credits, supporting detail and review documentation. Its description names the situations it is meant for: booking month-end accruals (accounts payable, payroll and prepaid), recording depreciation or amortization, posting revenue recognition or deferred revenue adjustments, and documenting an entry for audit review. The skill assists with the workflow but does not provide financial advice, and it says qualified financial professionals should review all entries before posting.